An identity provider whose JWT `iss` claim contains an internal hostname or an unusual port can still be registered for Workload Identity Federation on Claude Platform. This works because Anthropic's URL validation is limited to addresses it actually connects to. Choose a JSON Web Key Set (JWKS) configuration in which the issuer address serves only for string comparison with `iss`: `inline` mode, `explicit_url` mode, or `discovery` mode with `jwks.discovery_base` set. Under any of the three, Anthropic never fetches `issuer_url`.